**Code review: three mistakes in a Go batch client**

A pull request adds support for the Claude Message Batches API, the asynchronous way to run Messages API requests, using the Anthropic Go SDK. The review raises three problems.

**1. The wrong params type.** The author filled each request's `Params` field with an `anthropic.MessageNewParams`. A batch entry takes `anthropic.MessageBatchNewParamsRequestParams`. Fields such as `Model`, `MaxTokens` and `Messages` appear in both, so the fix here is a change of type name:

```go
req := anthropic.MessageBatchNewParamsRequest{
    CustomID: "ticket-42",
    Params: anthropic.MessageBatchNewParamsRequestParams{
        Model:     "claude-opus-5-6",
        MaxTokens: 16000,
        Messages: []anthropic.MessageParam{
            anthropic.NewUserMessage(anthropic.NewTextBlock("Summarize this ticket")),
        },
    },
}
```

**2. A missing argument.** The status check passes only `ctx` and `id` to `Get`. Batch service methods in the Go SDK expect a params struct following the batch ID, and an empty one still has to be written out:

```go
batch, err := client.Messages.Batches.Get(ctx, id, anthropic.MessageBatchGetParams{})
```

**3. Matching by position.** The author keeps a counter and pairs the first result with the first request, the second with the second, and so on. Batch results come back in any order, so this can attach an answer to the wrong ticket. Each result carries the `CustomID` set at submission, and that value is the key to use. The same rewrite should close the stream and check its error:

```go
stream := client.Messages.Batches.ResultsStreaming(ctx, batch.ID, anthropic.MessageBatchResultsParams{})
defer stream.Close()
for stream.Next() {
    result := stream.Current()
    fmt.Println(result.CustomID)
}
if err := stream.Err(); err != nil {
    log.Fatal(err)
}
```